A sales director has to choose which of three customer sectors her team should pursue next year. She needs an estimate of how large each one is, a view of where each is heading and a sense of the dangers, and she is tired of switching between a research site and her chat window.

IBISWorld's listing in the Claude marketplace addresses these tasks. It says that with the IBISWorld plugin, users can size markets, forecast trends and assess risk "without ever leaving Claude". The listing names banking, consulting, accounting, sales and other strategic workflows as the areas where this applies, so her planning work is among the stated uses. Her three questions correspond to market sizing, trend forecasting and risk assessment. She starts by selecting "Add to Claude" on the IBISWorld page on claude.com.